**In the Zoom plugin's Contact Center web example, the ID and status seem to sit at the same paths whether they come from an API call or an event. Am I reading that right, and what if the ID is absent?**

You are reading it correctly. The example takes the engagement ID from `engagementContext.engagementId` and the status from `engagementStatus.state`, in API responses and in event payloads alike. These reads use optional chaining (`?.`), which yields `undefined` rather than throwing when part of the path is missing:

```javascript
// from an API response
currentEngagementId = ctx?.engagementContext?.engagementId || "";

// from event payloads
currentEngagementId = evt?.engagementContext?.engagementId || "";
const state = evt?.engagementStatus?.state;
```

The `|| ""` on the ID reads means a missing engagement ID falls back to an empty string.